The rule was simple: reject a superseded plain text style guide whenever translators at a localization agency attach it. The server logged a `deny`, yet Claude's reply quoted the guide.

This behavior follows from how file checks, a beta feature for Claude Enterprise that screens some claude.ai uploads, treat text. In the unified Claude experience, the app usually reads a plain text or code file itself and sends the text with the message. That text gets no file check, and it can be stored before the organization's AI security server answers. If the app also uploads a copy of the file, a deny of the copy might not stop the text.

The agency's developer should keep **Check prompts and tool calls** on, since only a prompt check can see this text. For a long text, it might see only part, or nothing.